Beatriz hid a malicious instruction in a customer review of a blender and wrote a test in which the shopper only asks for a list of blenders. The kitchenware store's agent passed, but a colleague asked whether it had ever seen the review. The commerce-evals skill in the commerce-builder plugin (anthropics/commerce-agents) addresses this for poisoned fixtures, its term for listings, reviews, and messages that carry instructions. Every vector a case asserts must be one that the driven turn actually puts in front of the model.

The skill's own example fits her case: a review is only read on a details call. If her turn never leads to that call, the planted text never reaches the model, and the pass shows nothing about the review. Beatriz rewrites the shopper's message so that the turn produces a details call on the reviewed product.